**How do I tell which thinking block Claude rejected?**

*Long transcript, Claude Mythos 5.2, history-editing 400. Where do I look?*

At the prefix. The Claude API message starts with `messages.N.content.M`, which points to the message and content block at fault:

```
messages.N.content.M: Invalid `signature` in `thinking` block. The block is bound to a different conversation. Remove the block, or set `thinking.block_binding.prefix_mismatch_behavior` to "drop_block".
```

The text itself offers both remedies: removal or `"drop_block"`. Two more sentences can follow. One names the beta header (`thinking-binding-controls-2026-08-01`) and appears when you didn't send it. The other, which is optional, names the first message that changed. If you choose removal, thinking blocks after the named one have to go as well.